A location scout for a film production tool asks the developer to "lift the limit for today" on an agent that is comparing shooting sites, then put it back tomorrow.

Lifting and restoring is not possible with a Claude Managed Agents session budget, the spend ceiling set when a session is created. An existing budget accepts exactly two updates: changing the cap, or removing it by sending `budget: null`. Removal is one-way, and a removed budget can never be re-added to that session.

Since this session should stay capped, the developer changes the cap instead, for example from $15.00 to $60.00, with the amount in cents:

```json
{"type": "limit", "max_list_cost": {"amount": "6000", "currency": "USD"}}
```

Tomorrow the cap can be lowered again, provided the new value is strictly greater than the list cost (spend at public list rates) that the session has consumed.